# Who checks what: the API, the type checker and the client in anthropic-sdk-rust

The shared design rules in the CLAUDE.md of Anthropic's anthropic-sdk-rust repository divide checking among three parties.

**The API** validates media types, lengths and formats. The client sends what the caller passed, with nothing hoisted, merged, reordered, defaulted or dropped.

**The language's type checker** handles types. CLAUDE.md calls the rule "Parse, don't validate." A runtime type check is allowed only where the code can't continue without knowing the type, as with an error code that must be a string to dispatch on.

**The client** checks things the API never sees, such as the size of a local file. A cap that it needs for its own safety must be configurable.

Four cases lie outside the runtime-check rule: a `null` check on an optional value, a value that decides a security or permission question, a tool runner parsing a model's tool input into the tool's declared type, and reading into an error body that may not be an object where the read would otherwise throw.

Unrecognized data is treated in two opposite ways:

| Context | Treatment of an unknown value |
|---|---|
| Ordinary code, above all streaming and middleware | Passed through untouched |
| A permission or security decision | Treated as a denial |

Passing data through matters because the API adds enum members, union variants and fields, and a failure in streaming or middleware code tears down the caller's response. For a related reason, API output that goes into a new request is carried as raw data: rebuilding it from typed properties drops whatever the SDK version doesn't model.